Instead of sharing one API key among workloads, an organization on the Claude Platform can give each workload separate roles, a separate identity and a separate audit trail. The feature that makes this possible arrived on June 17, 2026, when Workload Identity Federation, Anthropic's replacement for static API keys, became generally available. Anthropic calls these per-workload identities service accounts.